The `break` statement is how Claude's Python code ends a search early in programmatic tool calling, the Claude API feature that lets Claude call your tools from code running in the code execution container (tool version `code_execution_20260120` or later). Claude's loop awaits one tool call per item and exits once the success criterion is met. Calls for the items still in the list are never made.

```python
endpoints = ["us-east", "eu-west", "apac"]
for endpoint in endpoints:
    status = await check_health({"endpoint": endpoint})
    if status == "healthy":
        print(f"Found healthy endpoint: {endpoint}")
        break  # Stop early, don't check remaining
```

Here `check_health` is a custom tool that your application runs.